A C# status board at a printing shop crashes at the line that reads each session's `Status`, and only since an operator halted the job-scheduling agent on the shop's self-hosted Claude Managed Agents server.

The field has changed shape. During a pause, every session of the agent that hasn't ended returns `status` (`Status` in C# and Go) as an object like the agent's own status, not as a string. Reading it can throw an error in the C#, Java, PHP, Ruby and Rust SDKs.

This Python SDK code reads it safely:

```python
client = Anthropic()

agent = client.beta.agents.retrieve("agent_local_011CYm1BLqPXpQRk5khsSXrs")
print(agent.to_dict().get("status"))

for session in client.beta.sessions.list(agent_id=agent.id, include_archived=True):
    print(session.id, session.environment_id, session.status)
```

Only an administrator sees all of the agent's sessions in that list, so other users may get a partial view.